SEP-2260, the Model Context Protocol (MCP) proposal created 2026-02-16, kept sampling during tool execution fully supported as the canonical pattern. Sampling is a server's request for LLM assistance. In this Python example, the `@mcp.tool()` handler receives a `Context`, calls `ctx.session.create_message` while it processes the client's tool call, and returns the text of the result.

```python
@mcp.tool()
async def analyze_data(data: str, ctx: Context) -> str:
    # Request LLM analysis while processing the tool call
    result = await ctx.session.create_message(
        messages=[SamplingMessage(role="user", content=...)]
    )
    return result.content.text
```